Some traffic and tools in a Claude Desktop Code session are not confined by the shell-command sandbox. Inference requests, telemetry, and checks for plugin updates that Claude Code makes on its own behalf fall in this group. Claude's simulator tools join it once the iOS Simulator is enabled. Claude's scripts escape the sandbox as well in one configuration: an administrator requires the sandbox and still permits Code Mode.